## `process.owner` and `enduser.id`

`process.owner` and `enduser.id` identify the developer in the OpenTelemetry records that Claude Code in the terminal sends to the collector set in the Enterprise Admin Console. `process.owner` is the computer's user name, and every record includes it. `enduser.id` is included unless **End-user attribution** is off. Its value is the name from the developer's sign-in to the organization's gateway, its identity provider, or Microsoft Entra ID. Otherwise, it's the email address of the developer's account.